Locking down ordinary delegation is half the job when a Claude Managed Agents coordinator (beta) also has dynamic workflows on. A workflow run, used for tasks such as reviewing many files in parallel, needs its own list of chosen workers and its own switch against self-defined inline agents. Both go in the `workflows` member of the `multiagent_20261001` block, next to `subagents`. Writing `"workflows": {"type": "enabled", "predefined_agents": [reviewer.id], "inline_agents": {"type": "disabled"}}` in Python sends the runs to the reviewer agent.